**Permission versus output: answering a tool call correctly**

*I've been treating "reply to the tool call" as one handler in my Claude Managed Agents integration. A reviewer says it should be two. Why?*

Because two different things can be owed, and each has its own event. When the agent calls a custom tool, you owe a result, which goes in `user.custom_tool_result`. When a tool call has paused for approval, you owe a decision, and `user.tool_confirmation` approves or denies it. That pause happens under `always_ask`, and it also happens under `auto` when the server reached no determination, so the approval handler is needed even if you never use `always_ask`. Both events go to `POST /v1/sessions/{id}/events`.